"Now using credits" is the notification Claude shows after a paid plan (Pro, Max, or Ultra) has switched from included usage to usage credits, the pay-as-you-go option for continuing past plan limits. It appears once the next request goes through on usage credits. Just before that, the earlier notification about approaching the usage limit may briefly remain on screen. The lingering message doesn't mean access was cut off.